**Q: Two Zoom apps, one dev and one prod. How do I switch between them?**

Use environment variables. The testing guide in the Zoom plugin for Claude (part of Anthropic's knowledge-work-plugins repository) keeps two files, `.env.development` and `.env.production`. Both define the same three variables, `ZOOM_CLIENT_ID`, `ZOOM_CLIENT_SECRET` and `ZOOM_ACCOUNT_ID`, and only the values differ:

```javascript
// .env.development
ZOOM_CLIENT_ID=dev_client_id_here
ZOOM_CLIENT_SECRET=dev_secret_here
ZOOM_ACCOUNT_ID=dev_account_id

// .env.production
ZOOM_CLIENT_ID=prod_client_id_here
ZOOM_CLIENT_SECRET=prod_secret_here
ZOOM_ACCOUNT_ID=prod_account_id
```

The values shown are placeholders. Fill the first file with the credentials of the Zoom Marketplace app you created for testing and debugging, and fill the second with those of the app that serves live users.